Three separate web routes were in the first design that a developer at a craft brewery sketched for his Claude approval service: one for questions, one for tool use and one for files. He then found that only one address gets configured and wondered how to tell the calls apart.

Inference hooks, available only to Claude Enterprise organizations, send each event to an AI security server, the HTTPS service that returns allow or deny. The top-level `type` field of the JSON body names the event:

| `type` | Sent for |
| --- | --- |
| `"prompt"` | a governed inference request |
| `"tool_call"` | a model response that contains tool calls |
| `"file"` | a file that a file check covers |

His handler reads `type` first and branches on it. It also needs a default branch, because an unrecognized value should be handled gracefully for forward compatibility.